**Q: I'm new to the Claude for Financial Advisors plugin. When I open a brief from /alts-brief, what's the first thing I'll read?**

An Executive Summary. Anthropic's /alts-brief skill, which prepares an advisor's review of a household's alternative investments ("alts"), calls for two or three plain-English sentences at the top, above the analysis. They describe the household's alts picture, including how it sits against the IPS target, the allocation target from the client's investment policy statement.

The summary has to match what the brief actually contains. If a read of a connected platform returned nothing, or the target is unknown, the skill tells Claude to say so in the Executive Summary instead of describing a picture the brief doesn't hold.